A data analyst is building a chart of how often on-call staff are woken by a phone call rather than an email. She has a pile of PagerDuty timeline records and needs to know how to tell them apart.

Each log entry has a `type`. The `pagerduty-api` skill in Anthropic's `claude-tag-plugins` repository lists eleven values:

```
trigger_log_entry
acknowledge_log_entry
unacknowledge_log_entry
assign_log_entry
escalate_log_entry
notify_log_entry
resolve_log_entry
snooze_log_entry
annotate_log_entry
responder_request_log_entry
status_update_log_entry
```

Her chart depends on `notify_log_entry`, because that type has a `.channel.type` field with the value `sms`, `phone`, `email` or `push_notification`. She keeps the `notify_log_entry` records and groups them by `.channel.type`. The entries come from `GET /log_entries` for the whole account or `GET /incidents/{id}/log_entries` for one incident.